`updated_at` is the timestamp to filter on when polling for Safety Cases, the cases about flagged messages that Anthropic sends, through the Safety Cases API (beta, part of the Compliance API). It lets a poller see a case again after the case changes. `created_at` is the wrong choice for two reasons: filtering on it misses a Safety Case that closes or gets a Safety Notice, a message from Anthropic, after your first read, and it can also miss a new Safety Case.